Pacific Community Ventures (PCV), a small nonprofit lender, scaled its qualitative research with Claude to 10x or more of what the same small team could manage before, according to its Claude case study. The work of its data scientists changed as well. They had been coding every survey response, meaning sorting each one into categories, and they shifted to running spot checks, which freed time for deeper analysis.